**Proof that traffic reached the new machine, not an older one**

A tool call through a Claude Enterprise MCP tunnel may be received by any install, so its success says little about a Docker Compose host that was just added. Start the stack there with `docker compose up -d`, confirm that it connects, and keep sending tool calls. Stop once that host's own log records a `200` or `202` status on a `request completed` line. The log to read is the one from `mcp-proxy`.